Main agent and sub-agent are two roles in the Claude Agent SDK for Python. The developer defines both, using `ClaudeAgentOptions` for the main agent and `AgentDefinition` for a sub-agent. They differ in who invokes them and what comes back. The developer invokes the main agent with `client.query()`, and its output streams to the developer. A sub-agent is invoked by the main agent with `Task(...)`, and its result is a single message returned to the main agent. The main agent is the one you talk to; sub-agents are its workers.